**`skills.list` or `skills.retrieve` in the Claude Python SDK: which one when?**

It depends on whether you already hold a Skill ID. Agent Skills are folders of instructions, scripts and resources that extend Claude, and `client.skills.list()` walks through every one your workspace can use, Anthropic's pre-built Skills and your custom uploads alike. Use it for discovery. `client.skills.retrieve(skill_id=...)` looks up a single known Skill and returns its details, including `display_name`, `latest_version_id` and `created_at`.

```python
client = anthropic.Anthropic()

# No ID yet: enumerate everything
for skill in client.skills.list():
    print(skill.id, skill.display_name)

# ID in hand: inspect one Skill
skill = client.skills.retrieve(skill_id="skill_01AbCdEfGhIjKlMnOpQrStUv")
print(skill.display_name, skill.latest_version_id, skill.created_at)
```